At an online grocery, the services already identify themselves to one another with X.509 certificates issued by SPIRE, the reference implementation of the SPIFFE workload identity standard. A developer adding a recipe suggester that calls the Claude API plans to reuse the certificate that the service already holds.

That certificate is an X.509-SVID, and Anthropic's Workload Identity Federation (WIF) does not take it. WIF accepts only the token form of a SPIFFE identity, the JWT-SVID, which is an ordinary signed JSON Web Token (JWT).

The recipe service therefore needs JWT-SVIDs made available to it. SPIRE issues one on demand through the Workload API. The service fetches it with the audience `https://api.anthropic.com` and presents that token to Anthropic's token-exchange endpoint.